Rafael leads IT at a design studio. He wants only verified phones and browsers to steer sessions running on staff computers, but he worries that everyday chat and API scripts would start demanding extra checks.

Trusted Devices fits. It requires a verified device before someone can view or steer Remote Control sessions from claude.ai, the Claude mobile apps, or Claude Desktop. Remote Control is the Claude Code feature that connects those apps to a session on a local machine. The setting applies to Remote Control in Claude Code and to Computer access in Cowork. Regular Claude chat, Claude Code in the terminal, and API usage are unaffected.

Trusted Devices is available on Pro, Max, Ultra, Team, and Enterprise plans and is off by default. On his studio's Team plan, an Owner turns on **Require trusted devices** for the organization.